Choosing which Workspace to read members from happens in the URL itself when calling the Claude API's beta List Workspace Members endpoint. The Workspace's ID, a string, goes between `/workspaces/` and `/members`, as in `/v1/organizations/workspaces/wrkspc_01AbCdEfGhJkLmNpQrStUvWx/members`. That segment of the path is the parameter named `workspace_id`, and the endpoint defines no other path parameter.